Right after a declined request, a taxidermy-course assistant gets a 400 error from its backup model. The same request settings work fine on the main model.

The app uses the Claude SDKs' client-side refusal fallback middleware (beta), which doesn't adjust settings to suit the fallback model. If the retry carries an effort level or a `speed` that the backup doesn't support, that model's 400 error is the result. The remedy is to set them on the fallback entry, for instance removing `speed`:

```json
{"model": "claude-haiku-5-5", "speed": null}
```

One setting is translated automatically. A request's `thinking: {"type": "between_tools"}` is sent as `disabled` on the retry, unless the entry's own `thinking` applies. When streaming in TypeScript, C#, Java or Ruby, an entry's `model` and `speed` are the only fields applied.